Examining or swapping out a 4xx or 5xx response before it turns into an exception is possible in the Anthropic PHP SDK. Typed exceptions for error statuses are raised only once the complete middleware chain is finished. Until then an error from the Claude API is an ordinary response object, because the `$next` closure given to each middleware hands back a response whatever the HTTP status is.